**Briefing: the rules that keep small business ads out of trouble**

The ad-manager skill in Anthropic's Small Business plugin gives Claude five rules for ad copy in its file `reference/ad_copy.md`. Each names the harm it is meant to prevent.

*Invented facts.* Claude is told never to make up a price, guarantee, discount or credential. The test is whether the owner has said it; if not, it stays out of the ad. The skill describes this as "a legal exposure, not a style preference."

*Response times.* An ad must never state a response time the owner cannot meet. The example given is "We answer in 15 minutes," which turns into a promise the owner will be held to once it appears in an ad.

*Superlatives.* Claims the owner cannot back are to be avoided. A line like "Best in the county" invites a challenge, the skill says, and reads as noise.

*Landing page mismatch.* The landing page is the page a reader reaches from the ad, and the two have to match. The skill calls an ad that promises USD 89 and lands on a page with no price "the fastest way to waste a budget."

*Platform restrictions.* Personal attributes, health claims and before-and-after imagery are restricted on most ad platforms, according to the skill. The cost it names is time: a rejected ad wastes days.

The plugin's README adds a general caution that the plugin does not provide financial, tax, legal or HR advice, and that its outputs should be reviewed by the user, and where appropriate a qualified professional, before use.